The Gemini MCP plugin gives Claude read-only access to a user's own trading data on the Gemini digital-asset exchange. Its account tools include `gemini_list_balances`, `gemini_list_derivative_positions`, `gemini_list_orders`, `gemini_get_order_status` and `gemini_list_trades`. Alongside these, the plugin's tool list in the Claude marketplace on claude.com contains `gemini_auth_status`, which is named for authentication status.